**We have pods and plain VMs under SPIRE. What should `subject_prefix` look like in the rule that lets them call Claude?**

Base it on the paths in your own registration entries. SPIFFE ID path conventions are defined by the operator, so no single layout is guaranteed. In Anthropic's Workload Identity Federation, `subject_prefix` is the federation rule's matcher for the token's `sub` claim, which holds the SPIFFE ID.

Two schemes are common:

- `spiffe://<trust-domain>/ns/<namespace>/sa/<service-account>` is the default that the `ClusterSPIFFEID` resource in spire-controller-manager emits.
- `spiffe://<trust-domain>/host/<hostname>/<service>` is used for VM and bare-metal workloads.

If your pods follow the first scheme and your VMs the second, a prefix written for the `/ns/` layout won't match the `/host/` IDs. Check which scheme each set of entries uses before writing the matcher.